The Admin API's project tag endpoints, a Claude Enterprise beta for labeling claude.ai projects, have four prerequisites:

- Access to project tags.
- At least one tag key (a reporting category such as `cost_code`), created by an organization owner.
- An Enterprise Admin API key with the scopes that the integration needs.
- The `ce-project-tags-2026-10-09` beta header on every request, which the latest SDK or `ant` CLI sends for you.